After raising the spending ceiling on a stalled job, a solar installer's proposal tool always sends the agent a "please carry on" message. A new engineer asks whether that nudge does anything useful.

It isn't required. In Claude Managed Agents (beta), a session that reaches its budget cap pauses its work, and a budget update resumes that work automatically. This holds for both kinds of update. One replaces the cap with a new `max_list_cost`, given in cents ("500" is $5) and strictly greater than the session's consumed list cost. The other removes the budget with `"budget": null`, which can't be undone.

The tool can drop the extra message and make only the update. Budget updates apply to sessions that were created with a budget, so a proposal job started without one can't be given a cap later.